Catching joins and departures in a Windows/C++ Zoom Video SDK app, as the Zoom plugin's minutes-calculation guide does it, means overriding delegate callbacks. Users arrive as a list, `IVideoSDKVector<IZoomVideoSDKUser*>*`, next to an `IZoomVideoSDKUserHelper*` argument. The code loops up to `GetCount()`, fetches each user with `GetItem(i)`, and reads `getUserID()`, plus `getUserName()` on join. The overridden callbacks are `onSessionJoin()`, `onUserJoin` and `onUserLeave`, in a `UsageTracker` class derived from `IZoomVideoSDKDelegate`.

```cpp
void onUserLeave(IZoomVideoSDKUserHelper* helper,
                 IVideoSDKVector<IZoomVideoSDKUser*>* users) override {
    for (int i = 0; i < users->GetCount(); i++) {
        auto user = users->GetItem(i);
        auto it = participants.find(user->getUserID());
        if (it != participants.end()) {
            it->second.leaveTime = std::chrono::system_clock::now();
            it->second.hasLeft = true;
        }
    }
}
```